One developer maintains the agent server behind a newsroom's fact-checking tool. He asks Claude for help configuring it, typing out descriptions of his setup from memory, and he would like Claude to work from material that matches the version he installed.

For self-hosted Claude Managed Agents, where you run the server, its database, and the sandboxes yourself, that material ships with the software. The archive for every release contains `operator-guide.md`, an operator guide written for that version.

Have Claude read that file. Claude can then help configure the server, run it, and write code that connects to it, such as the fact-checking tool's client code. With this option you install each release yourself, so the newsroom developer should point Claude at the `operator-guide.md` from the archive of the release that he is running.